A wedding planner, Esi, is chatting with Claude about seating when she remembers that the guest list lives in a Google spreadsheet. She wants it updated from the chat and wonders which files Claude can reach.

The Google Docs, Sheets, and Slides connectors, released in beta on October 6, 2026, handle this. Esi can paste a Google file link, or ask for a Google doc, sheet, or deck, and Claude creates and edits the file from the chat. On supported setups, the file opens in a pane beside the conversation. As for reach, Claude's access matches her existing Google sharing permissions. With the connectors turned on, she pastes the guest list link and describes the change, and she can also ask for a new doc holding the day's schedule.